**Who executes a tool that Claude requests**

When Claude asks for a tool you defined through the Claude API, the execution happens in your program. A database query or a call to another API is carried out by a function you wrote, which receives the tool's name and input from Claude's `tool_use` block. In Python, with `run_tool(name, tool_input)` as that function, the handoff is:

```python
for block in response.content:
    if block.type == "tool_use":
        result = run_tool(block.name, block.input)
```

Deciding which tool to request and when the task is done remains with Claude. This is the ownership rule of the agent loop: reasoning belongs to Claude, and the loop and tools belong to the developer.